The old release refused the migrated database, so the developer of a bakery's wholesale-order assistant finished her rollback of self-hosted Claude Managed Agents by restoring a database backup. That was on March 3. She wants a calendar reminder for resuming automatic deletion of dormant session files.

After any restore, idle cleanup (the deletion of a session's `/workspace` files after a set idle time) can remove files that are still needed. It stays off until the usual idle limit has passed, counted from the restore. Her limit is 7 days, so the reminder goes on March 10. A team with a 14-day limit would wait 14 days.

The date alone isn't sufficient if she runs 0.17.x or earlier, because cleanup then stays off until she upgrades again. When both conditions clear, she copies the files she wants first: days with cleanup off count as idle time.